Two kinds of workspace identifier appear in the Anthropic Terraform provider's `anthropic_beta_claude_tag_slack_workspaces` data source: Slack's own, starting with `T` (such as `T0123ABCD`), and the workspace's identifier starting with `slws_`. Where the data source shows that a workspace is the settings level behind `environment_id`, `guest_policy` or `instructions`, it gives the `slws_` kind. Under `items.sources.environment_id`, `items.sources.guest_policy` and `items.sources.instructions`, that value is the read-only string `slack_workspace_id`, the only field of `slack_workspace`.